To add many on-chain wallets or exchange accounts to TRES Finance at once, a user can supply a CSV/Excel file or type the entries by hand. A guided flow then covers choosing the wallet type, collecting and validating input, reviewing an editable HTML preview, gathering exchange credentials, and creating the entries in batches through the TRES MCP API. The TRES Finance plugin for Claude Code provides this as `tres-wallets-upload`. Anyone who meets the name `wallets-upload-v3` in older docs is looking at a legacy alias for the same skill.